**What does Claude hand over at the end of the Intuition Pumps ideation skill in the bio-research plugin?**

It hands over a 2-page Problem Ideation Document. Intuition Pumps for Scientific Problem Ideation is a reference file, `01-intuition-pumps.md`, belonging to the scientific-problem-selection skill in Anthropic's bio-research plugin. It guides a scientist through structured prompts for generating research ideas, which it calls "intuition pumps." The file instructs Claude to finish by producing this document, split into two halves. Page 1 is the Core Idea, which describes the project itself. Page 2 is the Critical Analysis, which examines the project's parameters, assumptions, risks and alternatives.